A chain of climbing gyms gives each region its own Claude workspace. A Go developer is writing a loop that points every workspace at the company's Google Cloud bucket, and she expects the client library to handle all the headers.

The loop attaches customer-owned storage, a feature of Enterprise Frontier Safeguards (EFS, in beta) that places a workspace's Sealed Safety Data in a bucket you own. Attaching and detaching are workspace requests that set `inference_data_privacy`. The Anthropic Go SDK sends her credential and `anthropic-version` on them, but it omits the EFS beta header. Her code has to pass `efs-2026-10-01` to the SDK on each attach or detach call.

Switching languages would not change this. The Python, TypeScript, C#, Java, PHP, Ruby, and Rust SDKs behave the same way, adding the beta header automatically only on External Storage requests, which concern Anthropic's record of the bucket.